Looking up the exact parameters for handling Agent Skills on the Claude API starts with deciding what is being handled. Work on the versions of a Skill falls under version management, described in the Skill versions API reference. Creating, reading, updating, or deleting the Skill itself (a folder of instructions, scripts, and resources for Claude) counts as a CRUD operation, and those belong to the Skill management API reference.